**Taking the MCP server version from the Git tag**

To have the version published to the MCP Registry come from the tag that triggered the GitHub Actions run, rewrite `server.json` in the job ahead of the `./mcp-publisher publish` step. A tag of `v1.0.0` yields the value `1.0.0` once the `refs/tags/v` prefix is removed, and `jq` stores it through a temporary file. Doing this is optional; in the preview registry's example workflow the step is named "Set version in server.json".

```bash
VERSION=${GITHUB_REF#refs/tags/v}
jq --arg v "$VERSION" '.version = $v' server.json > server.tmp && mv server.tmp server.json
```